**Anrok plugin: customer and product tools**

The Anrok plugin for Claude, which reads and updates Anrok tax data, has three tools for customers and five for products.

Customer tools:
- `create_customer`
- `get_customer`
- `list_customers`

Product tools:
- `create_product`
- `get_product`
- `list_products`
- `list_product_id_mappings`
- `list_product_tax_categories`

Both groups have a create, a get and a list tool. Products have two further list tools, one for product ID mappings and one for product tax categories.